**Can I make Claude think harder on just one message without editing my cached prompt?**

*I figured steering had to go in the system prompt, but mine is cached and only the occasional turn needs a nudge.*

The system prompt isn't the only place. With adaptive thinking on the Claude API, Claude decides for each request how much to reason, and you can steer one turn from the user message itself. For more thought, end that message with:

```text
Please think hard before responding.
```

For a quicker reply, end it with:

```text
Answer directly without deliberating.
```

Either ending leaves the cached prompt as it is. A system prompt line is the tool for guidance that should apply to every turn, while the message ending targets a single one.